**Where a Ruby Claude API client gets its tracing settings**

Choosing a tracer provider (the OpenTelemetry object that spans are created through) and setting trace options for Claude API calls both happen when the client is built. In the Anthropic Ruby SDK, you gather those choices into one hash, with the provider under `tracer_provider:` and trace options under `traces:`, and pass that hash to `Anthropic::Client.new` as `open_telemetry:`.

```ruby
client = Anthropic::Client.new(open_telemetry: {tracer_provider: OpenTelemetry.tracer_provider, traces: {content_mode: :content}})
```